**Q: I looped over all our linked organizations with the Compliance API settings endpoint, and `api_keys` is identical every time. I expected per-organization keys. Is this a caching problem?**

No, that's the normal behavior. In the effective organization settings response (`GET /v1/compliance/organizations/{org_uuid}/settings`), the `api_keys` array contains every Compliance Access Key configured for the parent organization. It doesn't depend on which linked organization is in the path, so the list repeats across your loop.

One exception applies: when you call with a key for a single organization, the array holds only that organization's keys.